**Q: We run SAP and a separate MES. How would Claude for Manufacturing reach systems it doesn't support?**

That is the job of the plugin's `custom-connector` skill, invoked by phrases such as "we use SAP" or "can you reach our MES?" It works down a ladder of seven tiers and stops at the highest rung that actually works:

1. Vendor MCP, meaning an MCP server that the vendor itself ships
2. Community MCP
3. A scoped API wrapper
4. A read-only database view
5. A Zapier bridge
6. Screen automation, as a last resort
7. A scheduled export

So if SAP or the MES can be reached on the first rung, the skill goes no further down the list.